Building a warehouse-robot simulator with a coding assistant takes one research group forty or fifty messages per sitting. The developer who runs the assistant sees token counts climb after each researcher's reply and wonders whether the spend buys anything.

It can. In interactive settings, Claude Opus 4.8 reasons more after user turns, which is the main reason it tends to use more tokens there. In long interactive coding sessions, that reasoning can improve three things: long-horizon coherence (staying consistent across a lengthy piece of work), instruction following, and coding capabilities. The price is higher token usage.

Both sides belong in the developer's report to the group. To get performance and token efficiency together, the guidance for Claude Opus 4.8 is to use `xhigh` or `high` effort, add autonomous features, and require fewer human interactions.